A regional news site is preparing for election night, and Samir, its site reliability engineer, wants one screen in Better Stack that gathers several charts together. Building them one at a time by hand would eat his afternoon.

For this kind of request, the Better Stack plugin for Claude offers the dashboard-builder skill. The plugin's listing in the Claude marketplace describes it as a guide for building Better Stack dashboards, to be loaded when a user asks to create a dashboard or to add multiple charts in Better Stack. Samir's plan meets both conditions. With the plugin added, he can ask Claude to create an election-night dashboard in Better Stack, or to add several charts at once, and either phrasing matches what dashboard-builder is meant for.